The International Rescue Committee (IRC) can't control what data most of its supported health facilities collect, or how, because national ministries of health run most of them. Formats differ from country to country and even between sites in the same region. In much of sub-Saharan Africa, the data begins in a paper register at the facility. The numbers sometimes land in DHIS-2, a digital health system, but more often they stay on paper until IRC staff transfer the aggregate figures into Excel by hand.